**We want to move our engineering org toward an AI-native software development life cycle. Should we begin by rolling it out to every team at once?**

Anthropic's piece "The path to an AI-native SDLC: where and how to start" describes a narrower beginning. SDLC stands for software development life cycle. The piece covers the prerequisites and three steps for getting started. First, agree on targets. Second, find your biggest bottleneck. Third, fix that bottleneck with one team. So the starting point it lays out is a single team working on the largest constraint, after targets have been agreed. The piece is listed under Coding on the Claude Resources page at claude.com/resources.